Repetitive lab work like data entry and file management can be automated so scientists can focus on discovery, Anthropic says, and the product it offers for this is Claude Cowork. For work that moves between applications, such as a clinical study in Word, trial data in Excel, research presentations in PowerPoint and team coordination in Outlook, Anthropic says Claude keeps context across all of them. That product is Claude for Microsoft 365.